**Q: Our CI image ships Terraform 1.7 and gcloud. Will that cover the Enterprise Frontier Safeguards platform setup for Claude on Google Cloud?**

Not yet. Terraform has to be version 1.9 or later, so 1.7 needs an upgrade, and two tools are missing from that image. Setting up a platform that offers Enterprise Frontier Safeguards (EFS, currently in beta) to its own customers on Claude models on Google Cloud (Google managed) takes four tools:

- the gcloud CLI, signed in
- the `ant` CLI
- `jq`
- Terraform 1.9 or later

Having gcloud installed is only half of that first item. Sign it in with:

```bash
gcloud auth login
```